**Q: Which Zoom products can actually give me an RTMS stream? And would I have to learn a different streaming protocol for each one?**

Five products are listed as supporting RTMS in the webhooks reference of the partner-built Zoom plugin for Claude (anthropics/knowledge-work-plugins):

- Zoom Meetings
- Zoom Webinars
- Zoom Video SDK
- Zoom Contact Center
- Zoom Phone

You learn one protocol. The reference states that, once connected, the WebSocket protocol is identical across all products. The differences come before the connection: each product has its own event prefix (`meeting.`, `webinar.`, `session.`, `contactcenter.`, `phone.`), and the Zoom Marketplace app type varies. Meetings, Webinars and Phone use a General App, Video SDK uses a Video SDK App, and Contact Center uses a Contact Center App.